A 400 response to an archive request on a Claude Managed Agents dream can mean that the dream has not ended yet. Dreams (research preview) are asynchronous memory curation jobs, and archiving is refused while one is `pending` or `running`. The fix is to bring the dream to a terminal state first, and cancellation does so at once by setting the status to `canceled`. With the Python SDK, that means calling `client.beta.dreams.cancel` before `client.beta.dreams.archive`:

```python
client.beta.dreams.cancel(dream.id)   # status becomes canceled
client.beta.dreams.archive(dream.id)  # now allowed
```